Say a team wants someone to approve each `bash` call before a Claude Managed Agents agent runs it. Letting the server judge calls under the `auto` policy would not guarantee that, because the server runs the calls it considers safe. The permission policy that fits is `always_ask`, placed on the tool that needs prior review. MCP tools need no change for this, as `mcp_toolset` already uses `always_ask` by default and is best kept that way.